A stargazing app on Claude Sonnet 5 begs in its prompt for replies that "never run long," yet the developer wants a guarantee about how much Claude can generate per call.

The hard limit on output in the Claude API is `max_tokens`. Claude doesn't write past it, and the number covers thinking and text together. Claude Sonnet 5 uses adaptive thinking by default, so the cap needs room for both:

```json
{"model": "claude-sonnet-5", "max_tokens": 4000}
```

Two details affect how the app should monitor it. In a tool loop, every request has its own limit, so five requests can together produce more than 4,000 tokens. A request with server tools can also call the model more than once, which means `usage.output_tokens` can come back higher than `max_tokens`.